**Could I reuse our on-call setup's Bundle by attaching it to a second channel through the API?**

*It already has the tools that team wants.*

The Claude Tag API can't do that. A Bundle is a named set of access attached to Slack channels or workspaces, and the Bundle that belongs to an on-call setup is off limits for both attaching and detaching by API.

There is a second restriction, tied to the place and not to the Bundle: where an on-call setup manages a channel or workspace, the API can't change attachments there. Any automation you write should skip the on-call Bundle and also skip those managed channels and workspaces. The API is in beta and is available to Claude Enterprise organizations only.